**Worked example: a bench scientist settles a memo's thesis with Claude**

A cell biologist is taking the Claude Academy course AI Fluency for Scientists (beta). Early in the course she planned how she would collaborate with an AI and decided what data she felt comfortable sharing. She also gave Claude context about her research, since the course notes that AIs tend to give generic answers without it and teaches how to make context persist between sessions.

In lesson 20 she starts a one-page memo about what will look most different in her work a year from now. She picks her lab head as the reader and opens her course chat, asking Claude to build on what it knows about her work from that conversation. The exercise proceeds in stages: structure, then thesis, then one paragraph at a time.

With an outline chosen, she needs a thesis statement, meaning the single point that the memo has to make. She sends:

```
Propose a thesis statement for the memo, in one or two sentences. Don't draft anything else yet.
```

She agrees with the proposal's focus on keeping up with new papers, disagrees with one claim that she finds too strong, and tells Claude both. The exchange repeats until the thesis says what she means.

Her choices follow the course's three rules for writing with AI. She objected to the strong claim because she is accountable, and every claim under her name is hers to defend. She gave feedback on one piece before moving on, which is working in pieces and rounds. Before the memo goes out she will read all of it, including whatever Claude drafted, shortened or rephrased. That keeps her involved in the structure, each piece and the whole.